**We currently pass an AWS Console key to `AnthropicAWS` in Python. How much code changes if we move to generated, expiring tokens?**

Very little. A short-term API key for Claude Platform on AWS goes into the same `api_key` option as a key generated in the AWS Console. You add an import from AWS's Python token-generator library and one call to create the token from your AWS credentials:

```python
from token_generator_for_aws_external_anthropic import TokenGenerator
from anthropic import AnthropicAWS

token = TokenGenerator(region="us-west-2").get_token()

client = AnthropicAWS(api_key=token, aws_region="us-west-2")
```

The generator takes `region`, while the beta `AnthropicAWS` client takes `aws_region`. Plan for expiry as well: the token lasts 12 hours at most and the SDK won't refresh it, so generate another and build a new client.